**The plan for my agent replacement looks harmless. Can I trust it?**

*Reviewing a pull request that replaces an agent with the Anthropic Terraform provider. The same change repoints every deployment at the new agent, and the plan shows nothing being archived. Approve?*

Don't approve it as a single apply. Destroying or replacing an agent permanently archives all of that agent's deployments, and the plan doesn't show this side effect. A clean-looking plan therefore tells you nothing about it.

Repointing the deployments in the same apply doesn't save them either. By default Terraform destroys the old agent first, so the deployments are archived anyway.

Ask the author for two applies: one that adds the new agent, moves the deployments to it and turns off the old agent's deletion protection, and a later one that removes the old agent.